A developer picking a default model on Claude Platform should, where possible, choose from the newest lineup instead of an older model that happens to remain available. Context size and output length do not separate the newest options, since all of them have 1M tokens of context and a 128K max output. Base price, quoted per MTok (million tokens), does differ. The cheapest starts from $0.10 input and from $0.50 output, which is Claude Haiku 5.5. Paying $2 and $10 gets Claude Sonnet 5.6, $4 and $20 gets Claude Opus 5.6, and $8 and $40 gets Claude Fable 5.2.